Ilya edits webinar clips for a marketing team, and his templates are laid out at 1920 by 1080 pixels. He asks the developer of their Zoom capture app to request pictures of that size, and the developer needs the matching number.

Picture size in Zoom RTMS, the protocol that delivers meeting media to a client, is set with the `MEDIA_RESOLUTION` enum. The RTMS data types reference in the Zoom plugin for Claude (anthropics/knowledge-work-plugins) lists four levels:

```
1  SD   854x480 or 640x360
2  HD   1280x720
3  FHD  1920x1080
4  QHD  2560x1440
```

Ilya's templates match value 3, `FHD`. Value 2, `HD`, would give him the smaller 1280x720, and value 4, `QHD`, is the largest at 2560x1440. `SD` is the only level with two pixel sizes, so code that handles value 1 should allow for either 854x480 or 640x360.